A solo developer is prototyping a TypeScript agent that renews library books through a town's website. Before writing the code that dispatches each click and page read to a browser, she wants to know whether a ready-made starting point exists.

It does. The Python and TypeScript SDKs for the Claude API each have a browser toolset class, which is in beta. The recommended way to begin with the browser use tool is through these SDK toolsets, and she can start from a partner's integration.

The alternative is handling the tool calls herself. In that case she adds `{"type": "browser_toolset_20260801"}` to `tools` in a Messages API request, runs each `tool_use` block against her own browser, and returns a `tool_result` for each one. The beta label applies to the SDK class, while the browser use tool itself is stable.